A cloud platform administrator returns from leave and hears that a teammate attached one of the company's cloud accounts to the organization during verification. Nobody wrote down which one, and the company has dozens.

She can find it in the Compliance API activity feed. The activity type `verification_portal_account_linked` records that an account was linked to the organization in the Verification Portal.

```
GET /v1/compliance/activities?activity_types[]=verification_portal_account_linked
```

The `account_id` string identifies the linked account: an AWS account ID, a Google Cloud project number, or a user profile ID such as `"uprof_01HX..."`. The `account_type` field tells her which kind it is, with the values `"aws_account"`, `"google_cloud_project"`, `"user_profile"` or `"unspecified"`, and more may be added over time. The `actor` field shows who made the link. Unlinking is logged separately as `verification_portal_account_unlinked`.